Cloud DNS, kube-dns with NodeLocal DNSCache, or kube-dns alone: a GKE Standard cluster's setup must be known before you write the `gke` entry for the `cma-sandboxes` Helm chart, which runs Claude Managed Agents (beta) sandboxes. To separate the two kube-dns cases, look for `node-local-dns` pods in the result of `kubectl -n kube-system get pods`; their presence means the cache is on. To learn the provider itself, open the cluster's page in the Google Cloud console and read the DNS provider field.